**What's a "partner skill" in Claude?**

It's a skill supplied by one of Anthropic's partners. A skill is a directory of instructions, scripts, and resources that Claude loads to handle a particular task, and partner skills are built specifically to work with that partner's MCP connector. An MCP connector is a connection that lets Claude reach an external service and its data.

Partner skills are one of the kinds available in the Claude apps, alongside Anthropic skills, organization-provisioned skills, and the custom skills you create yourself.